The Visier integration in the Claude marketplace lets users put questions to Vee about their people and work data in Visier. The listing's own wording is "Ask Vee questions about your people and work data in Visier." One condition is attached: the integration requires a Vee subscription, so adding it to Claude is not enough without that subscription.